**The agent says `claude-opus-5-6`, the deployment says `team-a-opus`**

Requests to Microsoft Foundry name a deployment, and a self-hosted Claude Managed Agents server fills in the model ID for that name. Here it would ask for `claude-opus-5-6`, while the deployment is called `team-a-opus`. Mapping `claude-opus-5-6: team-a-opus` closes the gap, as long as the deployment serves that same model. Comparable mappings are `claude-opus-5-6: us.anthropic.claude-opus-5-6` on Amazon Bedrock and `claude-haiku-4-5: claude-haiku-4-5@20251001` on Google Cloud. All of them go under `inference.model_id_overrides`.